A supervising attorney who cannot check a citation against a research connector needs to know which cites to examine first. Provenance tags answer that by marking each cite's origin. The default is `[model knowledge — verify]`. It is replaced by `[user provided]` for text the supervisor uploaded, `[statute / regulator site]` for text fetched that session from an official source, or a connector tag like `[CourtListener]` for a tool result in the conversation. Every statute, ordinance, regulation, rule and case citation in the Legal issues identified and Jurisdictional notes sections carries one in summaries from `/legal-clinic:client-intake`, part of Anthropic's claude-for-legal legal-clinic plugin.